Priya runs compliance at a hospital network, and her colleagues assume that once legal signs the contract with Anthropic, staff can put patient records into any Claude product. That assumption is wrong. A Business Associate Agreement (BAA) is the agreement under which organizations use Anthropic's HIPAA-ready services, and coverage always takes two things together: the signed BAA, and access to Anthropic's products through their HIPAA-ready configurations, such as the HIPAA-ready API or a HIPAA-ready Claude Enterprise plan. Claude Code has one extra route, because zero data retention (ZDR) also satisfies the configuration requirement for that product. Priya should therefore check both the signature and how each team reaches Claude. Even with both in place, her organization stays responsible for ensuring that its use of these services complies with applicable legal obligations.